**PreModelSwitch command hook on macOS and Linux**

A PreModelSwitch command hook (Claude Code v2.1.251 or later) can refuse a requested model switch by exiting with code 2 and writing a message to stderr. This one extracts `to_model` from the hook input with `jq`, blocks IDs containing `opus-4-6`, and also blocks when the input is unreadable:

```json
{
  "hooks": {
    "PreModelSwitch": [
      {
        "matcher": "claude-opus-4-6",
        "hooks": [
          {
            "type": "command",
            "command": "TO_MODEL=$(jq -er '.to_model // \"\"') || { echo \"Blocked: can't read hook input\" >&2; exit 2; }; case \"$TO_MODEL\" in *opus-4-6*) echo 'Opus 4.6 is retired for this project. Use a newer model.' >&2; exit 2;; esac"
          }
        ]
      }
    ]
  }
}
```